If a Claude API request loses both its system cache and its messages cache, check whether a feature was switched on or off since the previous request. Those two levels follow `tools` in the prompt cache's prefix order, and they are invalidated together by certain toggles. Enabling or disabling web search has this effect, and toggling citations does too.